Keeping the group that can work with Safety Cases small takes deliberate effort. A principal given the relevant IAM actions on Claude Platform on AWS reaches all workspaces, and so does a caller granted the relevant IAM permissions on Claude Models on Google Cloud (Anthropic managed); hand both out sparingly. Claude Platform widens access differently: each new Console Admin API key picks it up during availability, which is why key creation and possession should be restricted and unneeded keys deleted. These cautions apply to the beta Safety Cases API.